Timeouts on the Claude API's OpenTelemetry deliveries come in three parts. For each request, the destination's endpoint has 5 seconds to complete the TLS handshake. It also has 5 seconds to send the response headers. The delivery as a whole times out after 10 seconds, and any resend counts against that total. A destination is the OTLP endpoint that an organization configures to receive spans.